**Five things a user can do to a roadmap**

Five kinds of request are covered when Claude works on a product roadmap with Anthropic's Product Management plugin. A user can add an item, update the status of existing items, reprioritize them, move a timeline by shifting dates, or create a new roadmap from nothing. Choosing among these is the step called "Determine the Operation" in the roadmap-update skill.